**Avoiding a hand-written tool loop in Go**

Tool use with the Claude API is a back-and-forth: Claude requests a tool, the application runs it and returns the result, and the exchange continues. Go developers can write that loop by hand, which makes sense when a call needs a person's approval first, custom logging or conditional execution. Otherwise the recommended path is to let the Anthropic Go SDK drive it with `BetaToolRunner`, a beta feature used with the `toolrunner` package. Once a `runner` exists, one call runs the whole exchange:

```go
message, err := runner.RunToCompletion(context.Background())
```